**How many tokens did my Claude dream burn? Where do I look?**

Retrieve the dream with `GET /v1/dreams/{dream_id}` and read the `usage` object on the returned `BetaDream`. A dream is the Claude Dreams API's asynchronous job that reads a memory store and past sessions and writes a reorganized store, and its usage is broken into four counts: `input_tokens`, `output_tokens`, `cache_creation_input_tokens` and `cache_read_input_tokens`.

```json
"usage": {
  "cache_creation_input_tokens": 0,
  "cache_read_input_tokens": 0,
  "input_tokens": 0,
  "output_tokens": 0
}
```

The zeros are placeholder values from the example response. These field names belong to a research-preview API and may change without the deprecation period of stable endpoints.